**`DISABLE_PROMPT_CACHING_HAIKU` in Claude Code**

`DISABLE_PROMPT_CACHING_HAIKU`, set to `1`, disables prompt caching for the default Haiku model in Claude Code. The default Haiku model is whichever one the `haiku` alias resolves to. The variable applies wherever that model runs, and that includes the main conversation when it is your main model. Coverage of the main conversation requires Claude Code v2.1.283 or later.

```bash
export DISABLE_PROMPT_CACHING_HAIKU=1
```